Seeing which companies a Cube financial model contains, what its chart of accounts looks like and which dimensions it uses is something Claude can do for a Cube customer. Dimensions given as examples are Department, Entity, Product, Time and Scenario. Claude gets this view of the model through the Cube MCP server, which the Claude marketplace lists under the name Cube Software.